**Two gaps in a tutorial-style tool loop**

A simple Claude API tool loop written with `while True:` continues for as long as tools are requested and exits on anything else. That leaves two jobs to finish before it runs in production. Nothing bounds the number of requests for a single question, so add a per-turn cap. The exit path also fails to distinguish a finished answer from a response that ended for another reason. Fix this by inspecting `response.stop_reason` for values other than `tool_use`, for example `max_tokens`, and handling them.